**Q: When should I hold Claude Desktop updates for hosts with preinstalled SSH programs? Couldn't I stage the next release's binaries on the hosts early instead?**

Staging early isn't possible: a release's remote server and Claude Code can't be installed ahead of the release.

Hold device updates in either of these cases:

* Your SSH hosts must run the same versions as your devices.
* Devices run a Claude Desktop version earlier than 19.39161.1.

The hold prevents an ordering problem. If a device updates before a host has programs that the new release accepts, the device can't connect to that host or reach work that already runs on it. A hold means setting `disableAutoUpdates` to `true` and distributing releases yourself, security fixes included.